A chief of staff has to pass an industry report to an executive who will read only the first page and to an analyst who will check where everything came from. She wants to know the layout in advance. The `/market-trends` command in the research-agent demo of Anthropic's anthropics/claude-agent-sdk-demos repository specifies it under Output Format:

```markdown
Structure the report as:
1. Executive Summary (key trends at a glance)
2. Detailed Trend Analysis
3. Implications and Recommendations
4. Sources and Methodology
```

The executive can stop after the Executive Summary, which gives the key trends at a glance. The analyst can turn to Sources and Methodology at the end. Between them sit the Detailed Trend Analysis and then Implications and Recommendations.